After a Zoom app switches to granular OAuth scopes, its users do not all hold the same kind of scope. People who are new to the app receive the fine-grained granular scopes, while tokens of existing users carry the legacy classic values until re-authorization takes place. The change needs no review, provided the app only migrates or reduces scopes. These are the effects of classic-to-granular migration as stated by the zoom-oauth skill of the Zoom plugin for Claude (anthropics/knowledge-work-plugins).